# Worked example: sending one 1280×720 frame from a YUV file

Suppose a raw YUV file holds 1280×720 frames, and the frame at index 10 is to be sent through the Zoom Video SDK for Windows. The code follows the Send Raw Video example in the partner-built Zoom plugin (anthropics/knowledge-work-plugins).

**Sizing.** YUV420, also called I420, stores a frame as three planes: Y for brightness, and U and V for color. Y takes width × height bytes, and U and V each take a quarter of that.

- `ySize` = 1280 × 720 = 921,600 bytes
- `uvSize` = 921,600 / 4 = 230,400 bytes
- `frameSize` = `ySize + uvSize * 2` = 1,382,400 bytes

**Reading.** `LoadYUVFrame` opens the file in binary mode, seeks to `frameIndex * frameSize` (here byte 13,824,000), reads Y, then U, then V, and returns `file.good()`.

```cpp
std::ifstream file(filename, std::ios::binary);
if (!file.is_open()) return false;

size_t ySize = width * height;
size_t uvSize = ySize / 4;
size_t frameSize = ySize + uvSize * 2;

file.seekg(frameIndex * frameSize);
file.read(yBuffer, ySize);
file.read(uBuffer, uvSize);
file.read(vBuffer, uvSize);
return file.good();
```

**Sending.** `sendVideoFrame`, a method of `IZoomVideoSDKVideoSender`, takes seven arguments and returns a `ZoomVideoSDKErrors` value. In order they are `char* frameBuffer` (the Y plane or a full frame), `char* uBuffer`, `char* vBuffer`, `int width`, `int height`, `int frameLength` and `int rotation`. With the sender stored in `m_sender`, the call is:

```cpp
ZoomVideoSDKErrors err = m_sender->sendVideoFrame(
    yBuffer, uBuffer, vBuffer, 1280, 720, 921600, 0);
```

The example documents `frameLength` as the Y plane size, so the value is 921,600 and not 1,382,400. It lists 0, 90, 180 and 270 for `rotation`, and notes that `uBuffer` and `vBuffer` can be `nullptr` for NV12 frames.